# Code review: Compose changes for a Claude Enterprise MCP tunnel

A pull request adapts the reference Docker Compose file for a Claude Enterprise MCP tunnel to a network that has a forward proxy. The excerpt shows the fields under discussion.

```yaml
  mcp-proxy:
    ports:
      - "8080:8080"
    restart: unless-stopped
    stop_grace_period: 35s

  tunnel-client:
    command: ["connect", "--config=/etc/tunnel-client/config.yaml"]
    environment:
      TUNNEL_ID: ${TUNNEL_ID:?}
      HTTP_PROXY: http://proxy.example.corp:3128
      HTTPS_PROXY: https://proxy.example.corp:3128
    restart: unless-stopped
    stop_grace_period: 45s
```

**Delete `ports`.** `mcp-proxy` performs no authentication of callers, so whatever reaches it also reaches our MCP servers. The file should have no `ports` entries. For the same reason, keep unrelated containers off the Compose network and limit who can run processes on this host.

**Fix the forward proxy variables.** Remove `HTTP_PROXY`, which must not be set. The `HTTPS_PROXY` value has to start with `http://`, giving `HTTPS_PROXY: http://proxy.example.corp:3128`. Leaving out `NO_PROXY` is fine, because the forward proxy carries only connections to Anthropic. If it demands credentials, ask for a rule that admits the stack without them.

**Cover `setup` too.** That service needs the same `HTTPS_PROXY` line under a newly added `environment` key, unless it was deleted because we supply our own server certificate.

**Restore the client's grace period.** Our client config sets `drain_timeout: 60s`, and `stop_grace_period` should be longer. The reference value is `70s`. The proxy's `35s` is correct, as it exceeds `shutdown_timeout: 30s`.

**Put `depends_on` back.** The change dropped `mcp-proxy: {condition: service_started, restart: true}` from the client. That entry is what has Compose stop the client first and restart it together with the proxy. The client's read-only mounts of `./config/tunnel-client.yaml` and `./data/connect-token` are unchanged and approved.